The 8am MyCase plugin, which connects Claude to 8am's MyCase legal practice management software, includes a group of tools for linking people and companies to records. They are `add_clients_to_case`, `add_clients_to_company`, `add_companies_to_case`, `add_staff_to_case`, `add_staff_to_event` and `add_staff_to_task`. Alongside them, the plugin's tool list in the Claude marketplace also includes `convert_lead`.